Priya built a small internal dashboard that lists her design studio's Skills with a readable label and the newest version of each. Upgrading her Java client produces three kinds of compile errors: one on the label, one on the newest version, and one on the check for further pages.

All three trace to version 2.59.0 (2026-08-27) of the Anthropic Java SDK, where the beta Skills service, `client.beta().skills()`, adopted the generally available shapes:

- `BetaSkill`, the Skill object, switched to `displayName()` in place of `displayTitle()`. The same rename applied to `SkillCreateParams`.
- `BetaSkill` switched to `latestVersionId()` in place of `latestVersion()`.
- `SkillListPageResponse` and `VersionListPageResponse` dropped `hasMore()`.

She renames the first two accessors, including the label she sets when creating a Skill through `SkillCreateParams`, and rewrites her paging check so that it no longer calls `hasMore()` on either response class.